A server tool result that seems to be missing from a Claude API response may simply not have arrived yet. One response can mix a request for your code to run a client tool with an unfinished call to a tool Claude runs internally. The first appears as a `tool_use` block; the second is a `server_tool_use` block lacking its result block, which comes in a subsequent response.